Four navigation signals guide the refinement of an Agent Skill on Claude Platform, a Skill being a `SKILL.md` instruction file plus any bundled files that Claude reads as needed. They are unexpected exploration paths, missed connections, overreliance on certain sections, and ignored content. Each one describes something Claude does or fails to do with the Skill's files in practice. Authors watch for them while iterating and let those observations, rather than their own assumptions, decide what to change in the Skill.